If you set no permission policy on the built-in agent toolset in Claude Managed Agents, calls to tools such as `bash` or `write` run on their own, with no approval step. Custom tools, which your application executes, start from the same setting, and their calls arrive at your application carrying the mark `allow`. The policy behind both defaults is named `always_allow`.